**Editing the `env` block during a Claude Code session**

The `env` block of a Claude Code settings file is live for additions and edits: saving the file makes a running session apply new and changed values to its environment. Two cases need a relaunch. A feature that reads its variables once at startup, OpenTelemetry monitoring for example, holds on to its startup values until you start `claude` again. Deleting a variable from the file also leaves it set in the open session, and the removal counts only from the next launch.